A local events app reads flyers and fills in a title, a date, and a ticket price. Some flyers mention no price, yet prices show up in the listings anyway, and other flyers fail again when resubmitted.

The cause is the schema. With structured outputs or strict tool use, both of which hold output to a JSON schema, Claude Opus 5.6 can invent a required value that the input text lacks, or it can fail to match the schema. Retrying might not help.

The developer should make the price optional or permit `null`. Prompt and schema must agree: if the prompt says to return `null` for a missing price, the schema has to allow `null`. An `anyOf` does that for this field:

```json
{
  "ticket_price": {
    "anyOf": [{"type": "number"}, {"type": "null"}]
  }
}
```